Thinking blocks from ordinary turns, meaning turns outside a tool loop, do not have to be sent back to the Claude API, but doing so is recommended. A thinking block is the part of a response that represents Claude's reasoning before its answer. The advice has a practical basis: the models that keep earlier blocks use that reasoning. During a tool loop, sending blocks back becomes mandatory.